A passenger asks a Claude-based chat tool what the baggage policy is for an upcoming booking. The reply comes from the airline's policies and that booking, and it is checked against those sources before the passenger sees it. When the passenger then asks for a poem, the tool declines. Flight data is the only other material it answers from. Claude Platform, which labels offerings promptable or non-promptable, uses this airline support assistant as an example of a non-promptable offering, with limited output as the reason.